**Does any `ssh.exe` work with Claude Desktop on Windows, or is there a minimum?**

There is a minimum. When `sshClientPath` isn't set, Claude Desktop counts a client as usable for SSH remote sessions only if it is Microsoft OpenSSH (Win32-OpenSSH) version 9.4 or later. Your security software also has to permit that client to run. If you do set `sshClientPath`, the program at that path is the one to check. That program can be a client that isn't Microsoft's, provided `sshTransport` is set to `system-openssh`. One exception applies: a non-Microsoft client doesn't connect when the setting comes from the Enterprise Admin Console.